**Output and exit codes of `egress-check.sh`**

`egress-check.sh`, the egress check script for self-hosted Claude Code runners using the self-hosted Agent Proxy (public beta), prints one line per check, starting with `PASS` or `FAIL`. Any result other than `PASS` changes the final status:

```bash
status=0
result() { echo "$1 $2"; [ "$1" = PASS ] || status=1; }
```

It exits 0 when every check passes and 1 when any check fails. Status 2 signals a setup problem, such as an unset value or a missing program. In a control run outside the egress rule, `FAIL` on lines ending in `connects` or `answers` is expected.